**An email with a PDF gets rejected**

Marco, a sales rep, asks Claude to pass a customer's message along to his manager. It works for a plain note and fails for the message carrying a signed quote as a PDF. Asking for a draft instead fails too.

This is a built-in restriction of Claude's Microsoft 365 connector. No write tool supports attachments, so sending, forwarding and drafting all reject messages that have them. Marco has to forward that one from Outlook himself.

For messages without attachments, three tools put mail on its way once the organization has enabled write tools. `outlook_send_mail` sends an email as the user, `outlook_forward_mail` forwards an existing message, and `outlook_send_draft` sends a draft that already exists. All three require the Microsoft Graph permission `Mail.Send`.